**Q: Dumb question maybe, but is "session" in Claude Managed Agents just another word for the agent?**

No, they are two of the four core concepts, along with environments and events. The agent is a definition: model, system prompt, tools, MCP servers and skills. A session is a running instance of that agent inside an environment, the configuration for where it runs. You launch a session by referencing an agent and an environment configuration, and the session then performs one specific task and generates outputs. For example, a code-review agent is defined once, while reviewing a particular change is the task that a session carries out. Claude Managed Agents is in beta.